A clinic interviewing someone with a consumer problem needs to learn what type of debt is at issue, who has been contacting that person, and what documentation exists. The interview also establishes whether anything has been filed against the client and what the timeline is. In Anthropic's Claude for Law School Clinics plugin, the `/client-intake` template covering these points is `consumer.md`.